**Where Claude Opus 5.6 thinking blocks work**

Thinking blocks from Claude Opus 5.6 have two limits. They don't carry over to other models, and they work only in the account that produced them or a linked one; the API drops them elsewhere. Claude Opus 5.5's blocks, by contrast, carry over to several other models and aren't tied to an account. Keep sending the full history so that Claude Opus 5.6 can read its blocks after a switch back, and continue each conversation in the account (organization, on the Claude API) where it started.